**Briefing: "Building with Claude Managed Agents and Asana AI Teammates"**

**What it is.** "Building with Claude Managed Agents and Asana AI Teammates" is a session from the Code with Claude event in San Francisco. Its page on claude.com carries a short description and a link to watch the recording. The title names two products, Claude Managed Agents and Asana AI Teammates.

**The problem it names.** The description opens with a diagnosis addressed to the reader's own workplace: "Most of the AI value in your organization is locked in isolated experiments." The claim concerns where AI value currently sits. According to the description, that value is held inside separate experiments.

**The standard it measures against.** The next sentence reads, "That is not the Agentic Enterprise we’ve been promised." "Agentic Enterprise" is the description's name for the promised state, and an organization whose AI value is stuck in isolated experiments falls short of it.

**The role it proposes for AI.** The description lists three things that AI can help people do: ideate, orchestrate, and complete the work. It closes with the words "Not just support," which set those three activities against a role limited to supporting work.

**Whose view this is.** These statements are the session description's argument, offered as the framing for the session.